Ravi runs build automation for a logistics startup. He wants his provisioning code to set up and maintain the accounts meant for software, not people, in the company's Claude Platform organization. Until now he has kept their IDs in a text file.

The Anthropic Python SDK exposes service accounts at `client.organization.service_accounts`. To replace the text file, `list(**params)` calls GET /v1/organizations/service_accounts and returns `SyncPageCursor[ServiceAccount]`. For single accounts, `create(**params)` calls POST /v1/organizations/service_accounts, `retrieve(service_account_id)` calls GET /v1/organizations/service_accounts/{service_account_id}, and `update(service_account_id, **params)` sends POST to that ID path.

```python
# client is the SDK client; the params dicts hold request parameters
accounts = client.organization.service_accounts
page = accounts.list(**list_params)
account = accounts.create(**create_params)
account = accounts.retrieve(service_account_id)
account = accounts.update(service_account_id, **update_params)
```

Creating, retrieving and updating each return a `ServiceAccount`, so Ravi's provisioning code can pass all three results to the same handler.